A Claude-powered agent for a tool-rental shop checks stock and books pickups through function tools. Its developer has rewritten the system prompt four times with little gain and has begun to think the score cannot rise.

He has pulled only one lever. The example approach in the eval hill-climbing workflow for Claude apps (`/claude-api hillclimb`) uses its early rounds to find where the headroom is, meaning where the score has room to improve. It does this by trying different levers: the tool descriptions, the system prompt and `effort`.

For the rental agent, an early round might rewrite the booking tool's description, and another might change `effort`. The example makes one change per round and reruns the full case set each time, so each result can be tied to a single lever. The levers to be tried belong in the plan's "will change" column, approved before any file is edited.